A landscaping crew leader named Tomás has two doubts about handing off his office chores. He wonders whether tools for contractors fit a lawn and garden business, and he is not ready to leave anything running in the background before he has tried it.

The Claude marketplace listing for the Zapier for Home Services plugin addresses both doubts. The plugin is built for six kinds of company: plumbing, HVAC, roofing, electrical, cleaning and landscaping. Landscaping is on that list, so his trade is one of the intended ones. The listing also gives two ways of working: "Do it once from a chat or keep it running as an automation." Tomás can therefore have a task such as texting appointment reminders done a single time from a chat. If he later wants it repeated, the same plugin lets him keep it running as an automation.